# Voicemail Scopes in Zoom Phone

Anthropic's knowledge-work-plugins repository on GitHub contains a partner-built Claude plugin for planning, building and debugging Zoom integrations. Its OAuth skill carries a reference file, `granular-scopes.md`, that pairs each Zoom API endpoint with the granular OAuth scopes listed for it. A scope is written as product, action and resource separated by colons, and it may end in `:admin` or `:master`. The single-voicemail read scope shows all three forms:

```
phone:read:voicemail
phone:read:voicemail:admin
phone:read:voicemail:master
```

Voicemail listing has a resource name of its own. The reference gives "Get user's voicemails" three options: `phone:read:list_voicemails`, `phone:read:list_voicemails:admin` and `phone:read:list_voicemails:master`. "Get account voicemails" uses the same resource but offers only the `:admin` and `:master` forms. The unsuffixed scope does not appear for the account-wide listing.

Reading an individual message falls under `phone:read:voicemail`. Three endpoints share that scope in its unsuffixed, `:admin` and `:master` forms: "Get voicemail details", "Get user voicemail details from a call log" and "Download a phone voicemail". Downloading a message therefore has no scope name separate from reading its details.

Changes to a voicemail keep the resource and swap the action. "Update Voicemail Read Status" is mapped to `phone:update:voicemail`, and "Delete a voicemail" is mapped to `phone:delete:voicemail`. The reference lists both of these unsuffixed and with each of the two suffixes.